**Where can I add my own instruction in the message that carries tool results?**

*I'd like to return the results and also ask Claude a follow-up in the same turn.*

Put it at the end. In a Claude API `user` message with tool results, all `tool_result` blocks come first in the `content` array, and any text comes after the last of them. A `text` block ahead of a `tool_result` produces a 400 error. This order is correct when the assistant turn called only client tools, the ones your code runs:

```json
{
  "role": "user",
  "content": [
    { "type": "tool_result", "tool_use_id": "toolu_01", "content": "15 degrees" },
    { "type": "text", "text": "What should I do next?" }
  ]
}
```

If that turn also called a server tool that has no result block yet, send only `tool_result` blocks.